AirOps says the AirOps AI Marketing Platform helps users earn trusted third-party placements. In its Claude Marketplace listing, the company explains this as identifying and securing brand placements on high-impact sites that AI engines trust. The activity covers both finding those placements and obtaining them, and it is one of four uses AirOps names for the platform.